Take an English passage of 7,000 characters. On a Claude model older than the newer tokenizer, it works out to about 2,000 tokens, meaning the smallest units that a language model processes. On Claude 4.7 and later models or Claude Mythos Preview, that arithmetic undercounts, since the passage becomes approximately 30 percent more tokens there, and token counting with the chosen model is the way to an exact result. The rule behind the first calculation is the estimate of approximately 3.5 English characters per token, which belongs to the earlier models only.